# Decision guide: which Compliance API activity type answers the question?

The Claude Compliance API endpoint `GET /v1/compliance/activities` accepts an `activity_types[]` filter. The questions below lead to the type worth passing.

**Who viewed the cost report, and when?** Filter on `platform_cost_report_viewed`. The answer comes from `actor` and `created_at`. The only other fields are `id`, `organization_id` and `organization_uuid`.

**What happened to a memory-consolidation job?** These asynchronous jobs are called Dreams. Choose `platform_dream_created` for their creation, `platform_dream_archived` for archiving, and `platform_dream_cancelled` for a job that was cancelled before it completed.

**Was a workspace's clearance grant request removed?** Use `platform_clearance_workspace_grant_request_cleared`. Its `grant_type` gives the clearance grant type, and its `workspace_id` gives the workspace's tagged ID.

**Did a workspace's clearance program assignment change?** Creation and updates appear as `platform_clearance_workspace_program_request_set`, and removal appears as `platform_clearance_workspace_program_request_cleared`. Each has `workspace_id` and `program_slug`, the program's identifier. The opt-in or opt-out choice, `opt_decision`, is on the "set" type only.

**Did something try to authenticate with an outside token?** Select `platform_federated_authentication`. One type serves two callers: a federated workload identity exchanging an OIDC token for Anthropic API credentials, and an OAuth app presenting a token from its identity provider. It records attempts, so denied ones appear as well.

**Was an identity provider's registration archived?** An OIDC federation issuer is a registered external identity provider that federation rules can trust for workload authentication. Its archiving is recorded as `platform_federation_issuer_archived`, and `federation_issuer_id` holds the tagged ID of the archived issuer.